**Q: Same short prompt to the Claude API, usually quick, but every so often one run takes far longer for no visible reason. Would starting a second attempt in parallel help?**

Your pattern is a good candidate. Starting a second attempt at a deadline and keeping whichever finishes first is called hedging, and it is expected to help mainly where slow tasks come from sampling variance or stalls. Where tasks are slow because they are long, such as a large report with a lot to write, the second attempt is long too and little gain is expected. Confirm the cause of your slow runs first. Use hedging only for operations that are safe to run twice, and count on paying for a second attempt on each task that reaches the deadline.